In a workflow where Claude makes several tool calls, a developer may want it to think after one call and before the next. The Claude API feature that provides this is called interleaved thinking. It became available as a beta on May 22, 2025, and requests at that time switched it on with the beta header `interleaved-thinking-2025-05-14`.